At 63% of the price of running Fable 5 for the entire task, Sonnet 5 came within 10% of Fable 5's score on SWE-bench Pro when it had Fable 5 as an advisor, Anthropic reported on July 24, 2026. In this kind of arrangement a faster, cheaper executor model does the work and receives coaching only when needed, calling on a more intelligent model to review its plan and assess its work. Anthropic calls the method the advisor strategy.